**Q: I keep seeing the word "Skills" around Claude. I assumed it's just a fancy name for a saved prompt. Am I right?**

Not quite, because a Skill holds more than text instructions. Anthropic's Claude Skills Cookbook, in the anthropics/claude-cookbooks repository, defines Skills as organized packages of three things: instructions, executable code and resources. Together these give Claude specialized capabilities for specific tasks. The cookbook suggests thinking of them as "expertise packages" that Claude can discover and load dynamically. So instructions are one part of a Skill, but the package can also carry code to run and supporting resources, and Claude finds and loads it as the work calls for it.